**The `thinking` field versus `output_tokens`**

The `thinking` field of a `thinking` block in a Claude Messages API response is empty when the request didn't ask for a summary of the thinking. Its emptiness says nothing about cost, because thinking is billed as output either way. The `usage` object shows this. In a sample reply from `claude-opus-5-6`, the visible answer was the single letter `C`, and usage read:

```json
"usage": {
  "input_tokens": 95,
  "output_tokens": 31
}
```

Setting a lower effort level reduces the number of tokens used.